**Planning note: setting a first goal for Claude**

Sam is taking Orientation, the roughly 5-minute first lesson of Anthropic's Claude 101 course on Claude Academy. One aim of the lesson is to set a goal for what to do with Claude, Anthropic's AI assistant. Sam wrote this note while deciding.

The welcome video compares responsibilities to spinning plates, so I listed mine. I have a long project at work, an inbox to get through today, a cross-country move ahead, and dinners to plan for a household of picky eaters. I am also taking a challenging class, and I keep meaning to find a business idea.

The course names all of these as things a person can bring to Claude. Claude can help sort out what matters in the inbox, build a timeline for the move and plan a week of dinners. It can give personalized help with the class and help find a business idea.

The work project is different because I handle it in pieces. With Claude, I can come back to different pieces of it, pick up right where I left off, and build new ideas into something I am proud to share.

My first goal is the timeline for the move. Knowing what I want makes Claude's empty box easier to fill, so my opening message will be a request for help building that timeline. The work project comes second, after I have practiced collaborating with Claude, which the course says is a thing a person can learn.